**Sizing and inspecting the pool of warm agent pods**

New sessions in the Claude Agent SDK Kubernetes hosting cookbook can skip pod startup by claiming a pod that the gateway has already warmed. To see what that pool looks like at the moment, an operator sends a request carrying the bearer token of any valid tenant, for instance `curl http://localhost:8080/api/pool -H "Authorization: Bearer $ALICE_TOKEN"`. To choose how many warm pods the gateway holds ready, the operator sets a value in the `agent-config` ConfigMap, under the key `STANDBY_POOL_SIZE`.